**Q: When auto mode in Claude Code denies a command, is that final? I assumed I had to re-ask from scratch.**

It isn't final. Claude Code 2.1.89 (April 1, 2026) added two ways to try again.

For manual retries, commands denied in auto mode began showing a notification and appearing under `/permissions` → Recent tab, where pressing `r` retries them.

For automation, the release added the `PermissionDenied` hook, which fires after auto mode's classifier denies something. The hook can return this to tell the model that it can retry:

```
{retry: true}
```

The hook's trigger is specifically an auto mode classifier denial, and the returned value signals only that a retry is allowed.